**A dashboard identity that can't start a conversation**

A language-tutoring app has a dashboard that lists agent sessions. The developer reuses the dashboard's identity in the backend that starts each new lesson, and `POST /v1/sessions` fails with HTTP 403 while the listing still works.

The identity holds `roles/claude.viewer`. On Claude Models on Google Cloud (Anthropic managed), every route requires one Google Cloud IAM permission, and only two session permissions reach the Viewer role: `sessions.get` and `sessions.list` (`GET /v1/sessions`). The roles `roles/claude.user` and `roles/claude.admin` hold those two as well.

Anything that changes a session is limited to User and Admin: `sessions.create` for `POST /v1/sessions`, `sessions.update`, `sessions.archive`, and `sessions.delete` for `DELETE /v1/sessions/{session_id}`. The lesson backend therefore needs `roles/claude.user`, granted on the Google Cloud project. The dashboard can stay on Viewer because it only reads.